The standard Claude Code plugin structure includes five optional components at the plugin root. `commands/` holds slash commands, `agents/` holds specialized agents, `skills/` holds Agent Skills, `hooks/` holds event handlers, and `.mcp.json` holds external tool configuration. The plugins README in `anthropics/claude-code` shows them this way:

```
plugin-name/
├── commands/                # Slash commands (optional)
├── agents/                  # Specialized agents (optional)
├── skills/                  # Agent Skills (optional)
├── hooks/                   # Event handlers (optional)
├── .mcp.json                # External tool configuration (optional)
```